The anthropics/claude-code-playground repository, run by Anthropic's DevRel team, has two demo directories. `demos/` holds art-of-the-possible demos, each giving the result plus the story of how it was made, rather than a template to fork. `launch-demos/` holds demos shown at model launches, with the exact prompt and setup so that readers can try them for themselves.